**Adding runtime evidence to a legacy assessment**

Reading code shows how a legacy system is built, while timing data shows how it behaves in production. To bring that data in, the code-modernization plugin has Claude collect p50/p95/p99 numbers for important jobs or routes from whatever telemetry is on hand: batch logs, user-supplied runtime exports, or an APM MCP server. Every domain gets labeled with its wall-clock cost and its p99/p50 variance, and the results go into a small Runtime Profile table. When there is no telemetry at all, the assessment simply says so. This optional work is the production runtime overlay of the modernize-assess command.